The only people-operations person at a 60-employee design studio, Tomasz handles hiring on Monday, new-starter checklists on Tuesday, and review cycles whenever they come due. He keeps a messy document of prompts for each chore and would rather start from something ready-made that spans the whole job.

The Human Resources plugin for Claude Cowork fits that spread of work. It bundles 9 skills across five areas: recruiting, onboarding, performance reviews, comp analysis, and org health reporting. Tomasz adds the plugin, and its skills come named with a leading slash. Two examples are `/draft-offer`, which drafts an offer letter with comp details and terms, and `/comp-analysis`, which benchmarks a proposed offer against his comp bands.

If an admin manages plugins at his studio, the plugin may not be available to him yet.